An alert wakes a backend developer at an online bookstore: checkout is failing for some customers. He would like to ask what went wrong in ordinary sentences and get an answer based on his team's real records of the system.

The Coralogix plugin in the Claude marketplace is meant for this kind of work. According to its listing, the plugin enables Claude to work with a team's logs, metrics and traces, so that users can explore and debug issues through natural language. The listing names three activities: running queries, inspecting incidents and alert details, and grounding answers "in the data your team already relies on." With the plugin added and his team's data in Coralogix, the developer can ask Claude in plain words to inspect the alert's details and query the logs related to checkout.